**One line per cost code**

An accounting import that wants a single line per cost code doesn't need the projects behind it. If two claude.ai projects tagged `CC-4410` cost $864 and $300, the line reads $1,164. This Python SDK request to the Usage and Cost Analytics API (beta, Claude Enterprise with access to project tags) produces such lines:

```python
import anthropic

client = anthropic.Anthropic()

rows = client.beta.organization.analytics.cost.list(
    starting_at="2026-11-01T00:00:00Z",
    ending_at="2026-12-01T00:00:00Z",
    group_by=["tags.claude_project[cost_code]"],
    limit=1000,
)
```

The sole group-by value is `tags.claude_project[cost_code]`, where `cost_code` stands for your tag key. Per-project lines come from grouping only by `claude_project_id`.